**Q: I want a federation rule to admit exactly one Kubernetes service account, but I only see `subject_prefix`. Where's the exact-match field?**

You're looking at it. In a Workload Identity Federation rule for the Claude API, `subject_prefix` does an exact match on the JWT's subject unless the value ends with `*`.

```
system:serviceaccount:prod:worker     exact match
system:serviceaccount:prod:worker*    prefix match
```

The first value admits only that subject. The second admits any subject that starts with `system:serviceaccount:prod:worker`, because the trailing `*` turns it into a prefix match. For your single service account, leave the asterisk off. When neither form can express your logic, write a Common Expression Language (CEL) expression in the rule's `condition`.